**Q: Our code isn't on GitHub. Is there any way to kick off a session on it in our Claude Code self-hosted environment?**

Yes, start it from your terminal. Once the runner's credentials, network access and git proxy setting, your `origin` address and your pushed branch are in order, go to a checkout of the repository while signed in to claude.ai. Run `claude -p` with `--environment` and the environment's ID, which starts with `ccpool_`:

```bash
claude -p "Fix the login bug" --environment ccpool_abc123 --output-format json
```

When the session is created, you get one line of JSON beginning with `{"ok":true`. Review and merge the branches that sessions push on your own git host. Self-hosted environments are in public beta on Team and Enterprise plans.